The Airwallex plugin for Claude lists seven tools whose names begin with `create_billing_`, one for each kind of billing object: coupon, customer, invoice, meter, price, product and subscription. On the plugin's Claude marketplace page they appear as follows:

```
create_billing_coupon
create_billing_customer
create_billing_invoice
create_billing_meter
create_billing_price
create_billing_product
create_billing_subscription
```